**Should the third-party settings window be locked on a managed device?**

*I opened it on a test laptop and can't change anything. Did I break something?*

Nothing is broken. On a managed device running Claude Desktop on third-party (3P), the in-app configuration window at **Developer → Configure Third-Party Inference…** should open read-only, and confirming this is one of the checks for verifying a deployment. There is one exception: if your profile deliberately sets only app-behavior keys, an editable window is expected. Don't treat the lock as the whole check, though. On Windows, even a misspelled value under `HKLM\SOFTWARE\Policies\Claude` locks the window, so also compare the values in `managed-config.txt` from the diagnostic report.